**Approving test runs without approving the whole shell**

An agent that runs a project's tests needs `npm test` commands approved, but that doesn't have to mean pre-approving every shell command. The Claude Agent SDK lets an allow rule apply to matching calls only. Commands that fit the pattern are approved automatically, while any remaining `Bash` call that needs approval is left to the active permission mode. A rule written this way is a scoped rule, and the Python setting for this case is `allowed_tools=["Bash(npm test *)"]` (the TypeScript option is `allowedTools`).